Accountants at a property management company attach rent ledgers to their chats, and Claude runs scripts to total them. The finance lead would like her staff to approve every command first. For now they type "check with me before running anything" into each conversation.

An administrator setting replaces that habit. In Chat in Claude Desktop on third-party (3P), scripts run in the advanced file analysis sandbox, an isolated local VM where commands need no approval by default. When the administrator sets `"Bash"` to `"ask"` in `builtinToolPolicy`, Claude asks before each command.

The change isn't limited to Chat. The same policy applies to tasks and Code sessions, the surfaces that work with granted folders and a code-execution environment, so developers and task users under that configuration are affected as well.